**Which container to bounce after a config edit**

A print shop runs Claude's link to its job-tracking tool on one Docker host. The owner's developer has edited a file that looks like it concerns only the proxy, so restarting that single container seems the gentlest option.

For a Claude Enterprise MCP tunnel on Docker Compose, a restart of the proxy alone can cut open calls. After editing files in `config/`, the proxy (`mcp-proxy`) and the tunnel client (`tunnel-client`) are created again together, from the install's deployment directory:

```bash
docker compose stop tunnel-client &&
  docker compose up -d --force-recreate mcp-proxy tunnel-client &&
  sleep 5 && docker compose logs mcp-proxy
```

The tunnel client is stopped first, which gives open calls up to 60 seconds to end. The printed proxy log should show `mcp-proxy listening`. This method leaves a gap, in which the host takes no new requests until the new tunnel client connects.